**Release study: Claude Code 2.0.64 (December 10, 2025)**

*What did this version do for finding past work?* It added named sessions. The `/rename` command attached a name to a session, and the name could be used in two places: `/resume <name>` in the REPL and `claude --resume <name>` from the terminal. The `/resume` screen was also improved. Forked sessions appeared in groups, pressing P previewed a session, and pressing R renamed it.

*Was anything taken away?* Two tools were unshipped, AgentOutputTool and BashOutputTool. A new unified tool named TaskOutputTool replaced them both.

*Which new project directory did it support?* Claude Code gained support for `.claude/rules/` in this release.

*Did compaction change?* Yes, auto-compacting was made instant.

*What could `/stats` show afterwards?* The command began to provide statistics about a person's Claude Code use, with favorite model, usage graph and usage streak given as examples.

*What was new for Bedrock users?* There were two items. Claude Code added support for AWS Management Console credentials from `aws login`, and token counting on Bedrock became more efficient.

*Did the VS Code extension get anything?* It gained a copy-to-clipboard button on code blocks and on bash tool inputs.

*How were large images affected?* When an image was resized, Claude Code added image dimension metadata, which enabled accurate coordinate mappings for large images.

A person unsure whether an installation dates from before this release can run `claude --version` and compare the result with 2.0.64.